**Supervising the process: when the Managed Agents tool loop returns, raises or keeps going**

Anyone who runs Anthropic's Python reference custom tool loop for Claude Managed Agents as a worker needs to know its three outcomes. The loop requires Python 3.11 or later and `anthropic` 2.19.0 or later, and uses `sessions = AsyncAnthropic(max_retries=10).beta.sessions`.

**It returns normally** in two situations. Either `sessions.retrieve(session.id).status` is `"terminated"` on connecting, or the turn is over: a `session.status_idle` with a `stop_reason.type` other than `requires_action` has arrived, and no `session.status_running`, `user.message` or `user.define_outcome` followed. Leftover tasks are cancelled on the way out. Send the `user.message` before starting the loop, because it ends at once if the last turn in the history is finished.

**It raises or continues** on an API error according to status and operation:

| Status | `sessions.events.send` | Stream, retrieve, list |
|---|---|---|
| 401, 403 | Raises | Raises |
| Other 4xx except 408, 409, 429 | Logs, drops the event | Raises |
| 408, 409, 429, 5xx | Retries every 10 seconds | Reconnects after 1 second |
| No `status_code` (taken as 500) | Retries every 10 seconds | Reconnects after 1 second |

The last two rows have no upper bound and come in addition to the SDK's own retries, so a long outage leaves the worker alive and retrying.

**It keeps going** in two cases that look fatal. An error event inside the stream reaches Python as an `APIError` with status 200, which lies outside 400 to 499 and leads to a reconnect. An exception from a custom tool is caught around `await call_tool(call.name, call.input)` by `except Exception` and sent as a `user.custom_tool_result` reading `Tool failed: {error}` with `is_error` True. A tool that returns nothing is reported as `(no output)`.